A consultant is wrapping up an engagement and wants to hand back a client's Slack workspace with Claude's custom settings wiped. His plan was to delete the block from the Terraform configuration and apply.

That alone would leave the settings in place. Destroying an `anthropic_beta_claude_tag_slack_workspace` resource in the Anthropic Terraform provider removes it from the Terraform state but does not change the workspace in the API.

Clearing the settings takes an extra step before removal. He first applies an empty `settings` object:

```terraform
resource "anthropic_beta_claude_tag_slack_workspace" "example_beta_claude_tag_slack_workspace" {
  id       = "slws_01Hq8TzW5mKc2YbX7vNd4RfJ"
  settings = {}
}
```

Only then does he remove the resource. Cleared settings are inherited and cannot be restored, and clearing a stored `enabled = false` can turn Claude on, so he checks what the client expects first.